A freelance developer wants to change a piece of outside software, ship it with his own tool, and write a launch announcement. He wonders whether he owes a fee and whether he can mention the original authors to attract users. The software is Pillow 11.3.0, which the `THIRD_PARTY_NOTICES.md` file of Anthropic's anthropics/skills repository lists under the MIT-CMU License (HPND).

That license text grants permission to use, copy, modify and distribute the software and its documentation for any purpose and without fee. Three conditions apply. The copyright notice must appear in all copies. Both the copyright notice and the permission notice must appear in supporting documentation. The name of Secret Labs AB or the author must not be used in advertising or publicity about distributing the software without "specific, written prior permission." So he pays nothing, keeps the notices, and leaves those names out of his announcement unless he gets permission in writing first.